**I fixed the permissions problem that stopped my worker from mounting a memory store, but the session is still sitting idle. Do I have to start a new one?**

The existing session can be recovered. In self-hosted Claude Managed Agents (beta), a worker that can't mount a memory store fails the work item, which leaves the session `idle` with a `requires_action` stop reason and no error event.

To get it moving, send the session a `user.interrupt` event. That puts the session's work back in the queue, and whichever worker claims it next tries the mount again.

Do the steps in order: correct the cause on the host first, then send `user.interrupt`. In your case, the fix is making sure the user the worker runs as can create directories under `/mnt/memory`.